# Worked example: one sync run against the MCP Registry

An aggregator, a service that stores and builds on Model Context Protocol (MCP) Registry data, has already finished its first paginated download. The registry is in preview, so breaking changes or data resets may occur before general availability. For this later run the aggregator requests only changes instead of downloading everything again.

Its previous sync window ended a few minutes after midnight UTC on 2025-10-23. To keep a small overlap, it starts this window slightly earlier, at midnight:

```bash
curl "https://registry.modelcontextprotocol.io/v0.1/servers?limit=100&updated_since=2025-10-23T00:00:00.000Z"
```

The endpoint uses cursor-based pagination, and the first page looks like this:

```jsonc
{
  "servers": [
    /* ... */
  ],
  "metadata": {
    "count": 100,
    "nextCursor": "com.example/my-server:1.0.0",
  },
}
```

The `nextCursor` value goes into the `cursor` parameter of the next request, and the timestamp stays the same:

```bash
curl "https://registry.modelcontextprotocol.io/v0.1/servers?limit=100&updated_since=2025-10-23T00:00:00.000Z&cursor=com.example/my-server:1.0.0"
```

Suppose a record that the previous run already stored appears again because of the overlap. The aggregator deduplicates by server name and version, so the repeat is harmless. Overlap and deduplication together prevent retries and timestamp boundaries from losing updates.

Only when every page has been applied successfully does the aggregator save a new checkpoint, the timestamp for its next run.

An operator then spot-checks the versions of `io.modelcontextprotocol/everything`. In this request the name is a URL path parameter, and path parameters such as `serverName` and `version` must be URL-encoded, so the slash is written as `%2F`:

```bash
curl "https://registry.modelcontextprotocol.io/v0.1/servers/io.modelcontextprotocol%2Feverything/versions"
```